In the PHP SDK, `$client->beta->organization->users->list(limit: 10)` lists organization members through the Claude Admin API, the API for managing an Anthropic organization. The result offers two ways to read it. `->pagingEachItem()` auto-pages, fetching later pages as needed, and is available in version 0.55.0 and later. `->getItems()` returns only one page.

```php
$page = $client->beta->organization->users->list(limit: 10);
$onePage = $page->getItems();
```